# How to run several independent tasks at once with Claude Tag in Slack

Claude Tag lets you hand work to Claude from a Slack channel. When you have a batch of jobs that don't depend on one another, such as five separate bug reports, you can have Claude split them up. This is called fanning out.

**Step 1. List the tasks in a channel thread.** Each item should be something Claude can finish without the result of another item.

**Step 2. Ask for one thread per task.** This prompt is ready to paste:

```text
@Claude for each of these issues, start a new thread in this channel and fix it there. Open a draft PR in each, and post the links here when the threads are up.
```

**Step 3. Watch the channel.** For every task, Claude posts a top-level message in the same channel and does the work in the replies beneath that message. It also answers in the thread where you made the request, with a link to each new thread.

**Step 4. Review the tasks separately.** Every new thread gets a session of its own and a sandbox of its own, meaning an isolated workspace. The tasks therefore run at the same time, and you can review each one separately from the rest.

**When to use `!fork` instead.** Fan-out is for many independent tasks. If you have one existing discussion that you want to carry on in a new thread, use the `!fork` command.